Two different needs come up in a legal team's day: getting the morning's work sorted into a short memo, and getting an answer when one particular question arrives. Claude Cowork covers both with one skill. The morning sort is called daily mode, the on-demand answer is called topic mode, and the skill behind them is `/brief` from the Legal plugin.